**Request formats refused by Claude Tag's credential-minting block**

**Block requests that mint new credentials**, a setting on Claude Tag's federated Google Cloud identities, makes Agent Proxy refuse some requests by endpoint or format. Refused are Google's OAuth 2.0 token endpoint (`oauth2.googleapis.com/token`), any request framed as gRPC, gRPC-Web, or `$rpc`, and requests with a form body such as `application/x-www-form-urlencoded` or `multipart/form-data`. HTTP batch requests, whose path starts with `/batch`, are refused as well, so each call must be sent separately. This is current behavior and may change.